HTML and PDF are the two file formats a trainer can choose between when saving a copy of the participants' material in AI Fluency for pK-12 Train the Trainer on Claude Academy. To get either file, the trainer goes to the bottom of the learner workbook on its course page and uses the download buttons there.